# Commands and Skills in Anthropic's Product Management Plugin

Anthropic's Product Management plugin, in the `knowledge-work-plugins` repository, has two sets of parts with seven members each. Slash commands are typed by the user and are described by what they do. Skills are described by the subject matter they cover.

The seven commands are `/write-spec`, `/roadmap-update`, `/stakeholder-update`, `/synthesize-research`, `/competitive-brief`, `/metrics-review`, and `/brainstorm`. The seven skills are `feature-spec`, `roadmap-management`, `stakeholder-comms`, `user-research-synthesis`, `competitive-analysis`, `metrics-tracking`, and `product-brainstorming`. Both lists address the same seven subjects in the same order, but the names differ. The roadmap command, for example, is `/roadmap-update`, while the roadmap skill is `roadmap-management`.

Three of the skills show the kind of material involved.

**`roadmap-management`** deals with planning. Its coverage includes two named prioritization frameworks, RICE and MoSCoW, along with roadmap formats and dependency mapping.

**`user-research-synthesis`** deals with making sense of user research. Four methods fall under it: thematic analysis, affinity mapping, persona development, and opportunity sizing.

**`product-brainstorming`** deals with idea sessions. It covers four brainstorming modes, which are problem exploration, solution ideation, assumption testing, and strategy. Product management frameworks, session structure, and thinking partner behaviors also belong to this skill.

A product manager looking for RICE scoring therefore finds it under `roadmap-management`, one looking for affinity mapping finds it under `user-research-synthesis`, and one looking for assumption testing as a session mode finds it under `product-brainstorming`.